A freelance web designer has two clients this week. One wants a basic page where visitors leave a name and a message. The other wants a long questionnaire in which later questions depend on earlier answers and entries are checked as valid. He wonders whether a chat-based tool can handle both extremes.

According to the Ninout connector's marketplace listing, Claude can build forms through conversation across that whole range, "From a simple contact form to complex questionnaires with conditional branching and validation." The listing adds that once responses come in, Claude can analyze them right in the chat.

So he can describe the contact form and the branching questionnaire to Claude in the same way. Using the Ninout connector requires an Ask One, CREATIVE SURVEY, or Fan Fan Fan account and a contract for the Ninout MCP option.